**"Where" and "how long" are separate topics**

A developer building a museum audio-guide generator on the Claude API is writing the team's architecture notes. Under one heading, "data settings", she has lumped together where the model does its work, where the data sits, and when it goes away. A teammate asks whether one setting governs all three.

For a Claude Console organization, the kind used for building with the Claude API, these fall under two topics. Data residency is about place: it sets where inference runs and where data is stored. Inference is the model's processing of a request. Data retention is about time: it concerns how long Anthropic keeps data, and zero data retention belongs to this topic.

She splits the heading in two. The location questions go under data residency, and the duration question goes under API and data retention.